Per-product metric blocks, such as the Office Agent or Cowork metrics on a user-activity record, are present on every Claude Enterprise Analytics API record. An organization with no usage of a product sees zero counts, not a `null` object. Chat and Cowork unified is the exception: deployments that do not offer it leave its fields out of the response. Individual fields inside a block can be `null`, meaning the value is not available. For example, `distinct_skills_used_count` in `chat_metrics` is `null` when user activity is filtered by project.